Idleness, reported by `session.status_idled`, is only one condition to monitor in Claude Managed Agents (beta). A session may reach its budget or terminate, a scheduled run may never get a session started, and an MCP OAuth credential may be unable to refresh. Each condition maps to webhooks:

| Condition | Webhooks |
| --- | --- |
| Budget reached or session terminated | `session.budget_reached`, `session.status_terminated` |
| Scheduled run fails to start a session | `deployment_run.failed`, `deployment.paused` |
| MCP OAuth credential cannot refresh | `vault_credential.refresh_failed` |